When a small business owner phones a prospect, the first thing they mention is the buying signal from their list, the stated reason to call now. A wrong signal ends that call at once, and it also costs the owner's trust in all the other rows. A phrase like "Likely expanding based on industry trends" carries this risk because it is a guess dressed up as fact. Inventing such signals is one of the gotchas that Anthropic's lead-finder skill, part of the Small Business plugin, tells Claude to avoid.